**Locking down a fragile step in an Agent Skill**

**Q:** My Agent Skill runs a database migration, and I don't want the agent improvising on the command. How should I word that?

**A:** Be prescriptive. An Agent Skill should dictate exact steps when operations are fragile, when consistency matters, or when a specific sequence must be followed. Give the exact command and say plainly that it can't be changed:

````markdown
## Database migration

Run exactly this sequence:

```bash
python scripts/migrate.py --verify --backup
```

Do not modify the command or add additional flags.
````

The opening line demands the exact sequence, and the closing line rules out edits and extra flags. The rest of the skill doesn't have to be this strict, since most skills mix flexible and strict parts and each is calibrated independently.